**Q: Event names for keys, seats and config changes in the Claude for Government audit feed?**

The Claude for Government Compliance API groups them into three categories. Credential events include `api_key.created` and `api_key.revoked`. Seat and tier events include `seat_allocation.set`, `seat_allocation.tier_assigned`, `seat_tier.created`, and `seat_tier.updated`. Configuration events include `org_config.capabilities_set`. To pull only some of them, repeat the `activity_types[]` query parameter:

```http
GET https://<claude-for-government-host>/gateway-api/v1/compliance/activities?activity_types[]=api_key.created&activity_types[]=api_key.revoked
x-api-key: <your-compliance-api-key>
```

Keep the `[]`, since the API ignores the parameter without it. The names above are examples, and more types may be added.